**Shared CPU and memory among sessions on one self-hosted Claude Code runner**

Sessions running together on one runner in a Claude Code self-hosted environment (public beta, Team and Enterprise plans) share the container's CPU and memory, because the runner doesn't split those resources into per-session portions. To keep one session's memory use from ending the others, run one session per runner with its own memory limit. What the runner does cap is the number of concurrent sessions, and the flag that sets this number is `--capacity`.